Cost data, supplier identity, internal process detail and the names of other customers all sit in a plant's internal 8D, the eight-discipline corrective action report, and none of them may reach the customer copy. A recurrence is different: taking it out would be misrepresentation, so it is kept. In Claude for Manufacturing, the removals are shown as a diff that the quality owner reviews and approves, and nothing is filtered silently. This is how the plugin's `root-cause-capa` skill instructs Claude to produce the customer-facing pack.